`description` and `rubric` divide the work in a Claude Managed Agents `user.define_outcome` event. The first says what the agent should produce. The second holds the criteria that the harness grades against, in the form `{"type": "text", "content": <string>}`. The Python SDK sends the event to an existing `session` as follows:

```python
rubric = "- Every claim cites a source URL"

client.beta.sessions.events.send(
    session_id=session.id,
    events=[
        {
            "type": "user.define_outcome",
            "description": "Write a competitor-pricing report as report.md",
            "rubric": {"type": "text", "content": rubric},
        }
    ],
)
```

This event is the kickoff, so no `user.message` accompanies it.